A memory fact, as Anthropic's commerce agents guide defines it, is a small typed record with four parts: a key, a short value, a category, and the session it came from. The example keys given are `shoe_size`, `default_store` and `preferred_report_cadence`. Some keys are decided up front and every user gets them. The rest are discovered by the extractor, the separate agent that reads conversations and writes facts to the memory store.